**What a freelancer needs before asking an AI about a client's code**

Marisa builds websites for small restaurants. She has inherited a client's repository and wants an AI helper that works from the command line, where she already spends her day. She wonders what she has to arrange first.

The Claude Code CLI, which is Claude Code running in a terminal, fits this job. It has three prerequisites. Marisa needs a terminal or command prompt open, and she needs a code project to work with, which the client's repository provides. She also needs one form of access: a Claude plan that includes Claude Code, a Claude Console account, or access through a supported cloud provider. Any one of the three is enough. If she chooses a Claude plan, she should check that it is one that includes Claude Code.